**Claude Ship and its three agents**

Claude Ship is a set of agents, offered on Team and Enterprise plans, that help a team get its GitHub pull requests ready to merge. Each of the three agents handles a different stage.

*Code Review* finds problems. It reads a change together with the code around it and looks for issues such as logic errors, security vulnerabilities, and broken edge cases. Its findings arrive as inline comments on the affected lines, ranked by severity. Code Review is generally available.

*PR Steward*, in public beta, pushes fixes. Its work covers failing checks, merge conflicts, and review comments, whether those come from human reviewers or from review bots such as Code Review. It pushes commits that contain its fixes, and one of those fixes can start another review.

*Claude Approvals*, also in public beta, applies a policy. The team writes an approval policy file, and the Claude Approvals check tests pull requests against it and reports who still has to approve. The policy can set how many people must approve changes to a path and where Claude can post an approving review.

With all three turned on, a pull request can move through review, fixes, and an approval decision without the team managing each step by hand. What merges is still determined by the organization's settings and its GitHub branch rules. Claude Ship relies on AI, so it may miss bugs, security vulnerabilities, or other issues in a pull request.